**Loading tools on demand while keeping cache hits**

Modifying tool definitions in a Claude API request invalidates the whole prompt cache, which is a problem for an agent that needs additional tools partway through a conversation. A cache-preserving design starts with a small, cached set of always-loaded tools and defers the rest with `defer_loading`. When Claude finds one of the deferred tools, it arrives as a `tool_reference` block in the conversation history, and the same cache hit continues on every turn. The feature that performs this discovery is the tool search tool.